An organization can have Claude remember members' work context without Claude saving anything about their health, politics or religious beliefs. That is possible on Team and Enterprise plans because switching memory on leaves those categories off. Allowing them for the organization isn't enough either, since every individual user must opt in before anything of that kind is stored. The two independent controls are memory and sensitive topics.